`events/stream` implements push delivery in the Model Context Protocol (MCP) Events extension, defined by SEP-3415 (created 2026-10-05, for protocol revision `2026-07-28` and later). The client opens one such long-lived request for each subscription. Over Streamable HTTP, events arrive on that request's response stream; over stdio, they arrive as notifications on stdout. The subscription ends when the request is closed or cancelled, and the server's state lasts only as long as the request does.